A podcast-transcript search tool has its Anthropic Go SDK dependency refreshed regularly, always within the same major version. Its maintainer wants to know whether those small updates will eventually carry the tool to Claude API version `2026-10-21`.

They will not change the default. Each major version of an Anthropic client SDK sends one API version by default, so updates inside a major version keep sending that same one. The way to move to a new API version, such as `2026-10-21`, is to upgrade to a new major version of the SDK.

For the maintainer, this makes the API version change a planned major upgrade. The rule is shared by all of Anthropic's client SDKs, including Python, TypeScript, C#, Java, PHP, Ruby and Rust (beta), so any other service calling Claude would be moved the same way.